**Seeing how Claude Code is being used**

A person who wants figures on the use of Anthropic's terminal coding tool, as opposed to help with writing, reviewing, or shipping code, is looking for a reporting capability. Claude Code has one. The term for it is usage analytics, and searching the Claude Help Center for Claude Code usage analytics leads to the article that deals with this topic.